**Two sets of policy on one laptop**

A security administrator configures Claude Desktop for a third-party (3P) deployment, yet one engineer's laptop behaves as though some of the rules weren't there. He has been comparing configurations by hand to find the conflict.

Claude Desktop v5.1231.0 (2026-11-10) added a warning for 3P deployments when other Claude Code managed settings on a computer override the app's policy there. It surfaces in three places:

- The diagnostic report shows the warning together with the fix.
- Local Code sessions show a notice.
- The organization's OTLP collector gets an event.

For the one laptop, the diagnostic report is his starting point, since it includes the fix. The collector event can point him to other computers with the same override.